Comments and sections in Todoist are covered by five tools available to Claude. A user who wants comments added, found or updated is served by the tools named `add-comments`, `find-comments` and `update-comments`. For sections, the named actions are adding and finding, through `add-sections` and `find-sections`. These tools sit alongside task and project tools in the Todoist plugin, which is listed at claude.com/marketplace/plugins/todoist in the Claude marketplace.